No stop event ever marks the end of a live preview in Claude Managed Agents, and no events open or close its content blocks. A client ends the preview on the buffered event or on `span.model_request_end`. Anyone reusing a Messages API streaming accumulator also finds that a check for `content_block_delta` never matches, because the delta type here is `content_delta`. These differences are deliberate parts of the format used by event deltas, a beta feature.